"Create custom course materials" is a Claude Academy use case in the Education category, listed at 10 minutes. It shows educators how to use Claude to transform handwritten equations and notes into formatted documents in LaTeX, a typesetting language, without doing the typesetting by hand. The walkthrough follows a math professor who converts handwritten integration notes into a textbook-style chapter. It covers describing the task, uploading context, reviewing what Claude creates, and refining the result with follow-up prompts.